Some paused results from Claude's Message Batches API can't simply be finished with either kind of follow-up request. For these, the continuation goes into a subsequent batch and carries two things: the content from the `pause_turn` result and that result's resumption token. Since the token may expire shortly after the original batch ends, the follow-up shouldn't wait. This procedure applies when the batch request enabled Resumable Messages (beta).